# The life of a Modal deployment of the cookbook research agent

This sequence follows the Modal tier of the research agent hosting example in Anthropic's claude-cookbooks repository from first setup to removal.

**Before the first deploy.** The developer runs `pip install modal`, then `modal setup`, which authenticates through a browser window. The API key goes into a Modal secret called `anthropic`:

```bash
modal secret create anthropic ANTHROPIC_API_KEY="$ANTHROPIC_API_KEY"
```

**Build and launch.** From the `claude_agent_sdk/` directory, the developer runs `python hosting/modal/modal_app.py`. The build happens remotely on Modal, using `claude_agent_sdk/` as its context just as the local build does. No special image is involved: it is the `hosting/Dockerfile` image that the local Docker and Kubernetes tiers also run. A sandbox starts with `serve`, and a tunnel URL is printed.

**Serving.** The agent now runs through `modal.Sandbox`. The cookbook describes this stage as offering a public HTTPS URL and scale-to-zero, with no infrastructure to manage.

**If the server dies.** The cookbook's guide says that Modal does not probe `GET /health`. The sandbox remains up after a server failure, and requests to it fail.

**Timeout.** Modal keeps the sandbox alive until the `timeout=` value passed to `Sandbox.create` expires. For a sandbox with a dead server, this is the point at which it is reaped.

**Teardown.** Running `python hosting/modal/teardown.py` ends the deployment. Sandboxes are stopped and the volume is removed, which avoids charges for resources that sit idle.